**A numeric, empty or missing `key` in a Claude Code mod's drawing**

Writing `key: 3` on an input element is invalid in a Claude Code mod, because a key has to be a string with at least one character. Leaving the prop off or passing an empty string fails too. When the tree returned by the mod's `ui.render` hook, the hook that supplies what the mod draws, has such an element, Claude Code reports `<Input> needs a key` or `<Select> needs a key`. Supplying a non-empty string clears either one, and the same change resolves `<Button> needs a key`.